Structured outputs SDK helpers are the part of Claude Platform's structured outputs feature that concerns how the SDKs transform schemas. Structured outputs makes Claude's response follow a JSON schema sent with a Claude API request. Besides schema transformation, the helpers include options specific to three SDK languages: Java, PHP, and Ruby. They differ from the raw schema approach, in which a developer passes plain JSON in `output_config.format` because the schema comes from a file, an OpenAPI spec, or code that builds it at runtime rather than from a type in the language.